**Briefing: reviewing `k12-lesson-differentiation` materials before handover**

**Context.** The `k12-lesson-differentiation` skill (GitHub repository anthropics/k12-teacher-skills) produces a teacher plan and a worksheet for each group. Its `claude-artifact.md` file tells Claude to read the Claude Docs and the artboards (the printed pages on the Design canvas) back, compare them with the content file `differentiation.json`, and fix any mismatch.

**Plan and worksheets must agree.** The count of tasks on each worksheet matches what the plan says, as do the numbers and the level of thinking. Groups differ only in scaffolding and extension. The exit ticket's wording is the same in every place it appears.

**The content file governs.** Material that students read or use has no place on a page unless `differentiation.json` contains it, with decoration as the exception. An addition made during design is written into `differentiation.json` and the plan first. The plan names everything a worksheet uses, and a number line it discusses has to be visible, either in the Doc or on the Teacher figures page.

**Placement rules that apply.** "Teacher figures" is the canvas page for a graphic the teacher projects. Translations and extra printables each take their own page of the same canvas, as another series of artboards.

**Print rules that apply.** White text on a filled bar photocopies as a black block, so titles and table headers use dark text. The minimum for body text is 12 point, and a writing-space label matches the size of its question. Every row someone writes in needs a set height, about an inch and a half for a student's cell and up to two inches for the youngest. Without one, a row sizing itself around empty cells collapses to almost nothing.